**Filtering by project on older self-hosted Sentry**

For requests that should stay robust across older self-hosted Sentry versions, the sentry-api skill in Anthropic's claude-tag-plugins repository advises putting the numeric project ID in the `project` parameter. Current docs let `issues/`, `events/` and `stats_v2/` take either that ID or the slug. The IDs can be looked up at `/api/0/organizations/{org}/projects/`. URL paths follow their own convention: an organization or project appears by slug, whereas an issue, event, rule or member appears by its numeric or hex ID.